**I built a Claude Code mod that shows a code snippet. It's nicely colored in my terminal, but a teammate using the VS Code extension sees flat text. Did I break something?**

Nothing is broken. The `Code` element of a Claude Code mod draws source text with Claude Code's own syntax colors, or draws a diff, but the VS Code extension handles it differently. There, `Code` shows the contents of its `source` prop as plain text, with no colors, no line numbers and no diff shading.

```javascript
Code({
  language: 'javascript',
  source: "const name = 'mods'\nconsole.log('hello ' + name)",
})
```

In a terminal pane this snippet appears in syntax colors. Those colors come from the user's theme, so the theme of the person running the mod decides how the code looks.